**monday.com's five lessons from its agent-first rebuild**

monday.com's team rebuilt its platform around people and AI agents working together, and it shared five lessons for companies planning a similar rebuild in Anthropic's August 20, 2026 article:

1. The mental model is harder to change than the technology.
2. Small teams move faster when everything is changing at the same time.
3. Adoption depends on trust as much as it does on capability.
4. Capability needs infrastructure to match.
5. Build on what already works.